A backend developer keeps one project on GitHub and another on GitLab. In Claude Desktop's Code tab, her GitHub pull requests appear as usual, but the GitLab merge request she opened this morning never shows up.

The likely cause is `disableNonessentialServices` ("Block nonessential services"), a managed configuration key of Claude Desktop on 3P (third-party deployments). With it on, the Code tab's pull request bar stops updating or adding GitLab merge requests and Gerrit changes, while GitHub pull requests still show. To get GitLab status back, her administrator would set the key to its default, `false`.

Administrators should not read the quiet bar as proof that all such checks have ended. Claude Code may still check GitLab or Gerrit unless `disableNonessentialTelemetry` ("Block nonessential telemetry") is also on.